The Ninout connector for Claude, the official plugin for working with Ninout forms in chat, lists both deletion and retrieval tools. Its deletion tools include:

```
delete_question
delete_answer_item
delete_sub_item
delete_variable
delete_questionnaire_variable
delete_lookup
delete_ai_lookup
delete_complete_action
delete_service_integration
delete_creative
```

Its retrieval tools include `get_ai_lookup_request` and `get_ai_lookup_response`. Each of the ten deletion tools above starts with `delete_`, and both retrieval tools start with `get_ai_lookup_`.